**If our key becomes unusable, does the Activity Feed depend on it too?**

The Activity Feed doesn't depend on your key. Under customer-managed encryption keys (CMEK) on Claude Platform, the Activity Feed, audit logs, and telemetry network traffic such as OpenTelemetry are encrypted with Anthropic's key.

That placement is deliberate: these records are kept under Anthropic's key so that you can maintain compliance even if your own key can't be used. The features stay available under CMEK. When you list which data your key encrypts, put these three in the Anthropic-key column, apart from items like message content and files, which your key does encrypt.